The renewal-tracker skill in Anthropic's claude-for-legal commercial-legal plugin applies a business-day check to every cancel-by date. Its rule is that the date in the renewal register must be the last business day on which notice is effective, not the calendar date. The skill states that a calendar date falling on a weekend is the single most common way a renewal deadline gets missed, and that the register should catch it once, at ingest.